First-line review of incoming contracts, support ticket triage and the surfacing of new sales leads are examples of work that Atlassian's customers want to hand to an agent, according to Anthropic's case study on the company. Because this work is consequential and repeatable, it raises a higher bar than chat, where asking for a summary or a draft still leaves the work to a person. Atlassian's Head of AI, Sherif Mansour, said the company must next make its capabilities usable by agents, so that agents are "an equivalent customer of our software."